An online furniture shop reaches Claude through Amazon Bedrock. Its support bot checks stock through a hand-written `while` loop that inspects each reply, calls the inventory function and resends the conversation. The developer wants to delete that loop without leaving Bedrock.

Anthropic's SDK tool runner can replace it. The tool runner handles the agentic loop, error wrapping and type safety, and it is supported in beta with the Messages API for all models on both Amazon Bedrock and Amazon Bedrock (bedrock-runtime). The developer defines the stock check with the SDK helpers, such as the `@beta_tool` decorator in Python, and passes it to the runner.

One limit affects later plans: tool runner support for Managed Agents is not listed for either Bedrock platform. That pairing is listed, in beta, for the Claude API and Claude Platform on AWS, which is a separate platform from Amazon Bedrock.